# Why a self-hosted Claude Code fleet needs default-deny egress

A self-hosted environment runs Claude Code cloud sessions on runners that an organization deploys inside its own network. The feature is in public beta on Team and Enterprise plans. The code a session executes is model-directed, which means it can try to open a connection to any host at all. Default-deny egress is the network policy that limits the reach of those attempts: outbound traffic is blocked unless its destination is on an allowed list.

The allowed list for runner and session containers has three parts: the hosts in the product's network requirements table (such as `api.anthropic.com`), the git host, and the particular internal services that sessions have to reach. The containers belong in a network segment or namespace that permits only those destinations. A deployment behind a self-hosted Agent Proxy uses the runner egress rule in place of that list.

Responsibility for this policy sits with the operator. Claude Code has no means of checking that the restriction exists and no means of enforcing it, so it must be applied at the organization's own network boundary, for every environment.

Permission modes are no substitute. `Bash` is already in the default pre-approved tool set, so a shell command that contacts an outside host runs with no prompt, even when auto mode is off.

The git entry on the list can sometimes shrink. For repositories on github.com, a runner started with `--use-anthropic-git-proxy`, or with `CLAUDE_RUNNER_USE_GIT_PROXY=1` set, asks Anthropic to serve git for its sessions, and its `github.com` git traffic then travels through `api.anthropic.com`. The `github.com` path is still required if the runner sets `--push-outcome-on-release` or pushes from a `post-session` hook.